Priya manages an engineering group at a logistics company, and she wants to hear firsthand how the people who build an AI coding tool check their own work. She would like one hour on her calendar that she can bring back to her team as practical steps.

Anthropic scheduled a webinar that matches this goal, titled "How the Claude Code team does code review," for November 18, 2026, from 12:00 to 1:00 PM PT. Morgan Westlee Lunt, a PM on Claude Code, was named to lead it. The announcement promised three things: a look at each layer of the review process, an account of where humans stay in the loop, and guidance on how other teams can adopt these practices. The last of these speaks to Priya's wish for something her own group could use.